**How do I find out where people came across my Threads posts?**

The Threads Insights - Automations.app plugin in the Claude marketplace includes `threads-discovery-sources`, a skill that explains where users discovered Threads content. It comes with a condition: it applies when native Insights, the analytics built into Threads, shows a source breakdown. A source breakdown divides discovery by where users found the content. Check first whether your native Insights displays one. If it does, the skill can explain what that breakdown says about where users found your posts.